Peering phone numbers in Zoom Phone are listed, added, updated and removed through a single path, with the HTTP method choosing the action. Listing carrier peering phone numbers uses a second path and a GET request. In the Zoom Phone API inventory held by the Zoom plugin in Anthropic's knowledge-work-plugins repository, these calls form the Provider Exchange tag.

```
GET    /phone/peering/numbers           listPeeringPhoneNumbers
POST   /phone/peering/numbers           addPeeringPhoneNumbers
PATCH  /phone/peering/numbers           updatePeeringPhoneNumbers
DELETE /phone/peering/numbers           deletePeeringPhoneNumbers
GET    /phone/carrier_peering/numbers   listCarrierPeeringPhoneNumbers
```